**Which starting models can skip the context editing check for Claude Opus 5.6?**

Only Claude Sonnet 5.6 is left off that item. For an agent that uses context editing, the Claude Opus 5.6 migration checklist asks you to confirm that the agent saves tool results, and the item covers Claude Opus 5.5, Claude Opus 5, Claude Opus 4.8, Claude Opus 4.7, Claude Opus 4.6, Claude Opus 4.5, Claude Opus 4.1, Claude Sonnet 5.5 and Claude Sonnet 5. The other way out is not using the feature: an agent without context editing has nothing to verify here. This applies to Messages API code. Claude Managed Agents users follow separate steps for moving an agent to a new model.